**Fixing one upload error may reveal another**

A pipeline that publishes plugins to a Claude Enterprise organization can correct everything named in an error message and be refused again. The message of a refused upload is not always a complete list, and the server applies further checks beyond the documented upload requirements. A refusal for breaking a requirement is a `400` without an `error_code`, and it leaves no plugin or version stored, except where a rule says otherwise. This holds for creating a plugin and for creating a version in the Plugins API.